To allow editing, writing, `npm test` and `git commit` when setting permissions for Claude Code hooks, list those tools under `permissions.allow`, as in `{"permissions": {"allow": ["Edit", "Write", "Bash(npm test:*)", "Bash(git commit:*)"]}}`. The file that holds this configuration is `.claude/settings.json`. The guidance and example come from claude-automation-recommender, the skill that the claude-code-setup plugin in anthropics/claude-plugins-official uses to recommend Claude Code automations.